**How do I decide whether an old rule in my system prompt stays or goes on Claude Fable 5? Each one was added to fix a real problem once, so deleting feels dangerous.**

Judge it against what the model does by default. Refactoring existing prompts and skills is one of the recommended scaffolding changes for Claude Fable 5, and the criterion is output quality: when default performance is better without an older instruction, consider removing it.

The history of a rule tells you what a prior model needed. Skills developed for prior models are often too prescriptive for Claude Fable 5 and can lower the quality of its work, so keeping everything has a cost too. Run representative tasks with and without the rule, compare the results, and drop the rule if the version without it wins.